**Where's the MCP Apps spec, and what namespace is it under?**

Look in the `specification` folder of the `modelcontextprotocol/ext-apps` repository on GitHub, at https://github.com/modelcontextprotocol/ext-apps/tree/main/specification. The namespace for MCP Apps, the official Model Context Protocol extension for interactive user interfaces, is `io.modelcontextprotocol/ui`. Specification work on the extension falls to the MCP Apps Working Group, and that includes the related SEPs, the proposals through which MCP changes are put forward. Under that namespace the specification covers areas such as the app lifecycle, the interaction model between user, app, and host, content types, and the security model.